**Q: So when an agent spotted a bug in the original toml package during the run1-toml migration, it fixed it in the TypeScript version, right?**

No, it reproduced the bug. Amendment A2 to the run1-toml rulebook in anthropics/code-migration-kit-with-claude-code, a set of 10 post-stress-test amendments drawn from diff-report.md, required defects in toml 0.10.2 to be ported bug-for-bug and marked `BUG(port): <repro>`. Parity checks against Python assert the defective output, and fixes wait until after parity. A2 also covered indexing: any index access whose Python counterpart can raise `IndexError` must replicate the throw with a bounds check or carry a marker. In its words, "Silent undefined is a defect."